**I grepped `top_p=` and got zero hits. Am I clear for `anthropic` 1.x?**

*Our request options live in config dicts that get passed into the Python SDK calls.*

Not yet, because a search for the keyword-argument form misses quoted dict keys. The `anthropic` Python SDK 1.x removed three sampling parameters: `temperature`, `top_p` and `top_k`. Search for all three names in both forms:

```python
top_p=0.9        # keyword argument
{"top_p": 0.9}   # quoted dict key
```

Searching the bare name with `rg -n -F "top_p"` catches both. Expect noise from the broader search, and count only the hits that feed Anthropic SDK calls. A `temperature` variable in thermostat code shares the name and nothing else, so it stays untouched.